Suppose a conversation on the Claude API grows turn by turn until one request carries a prompt of more than 100,000 tokens. That request is billed at the higher prices, even if much of its prompt is served as a prompt cache hit. The shorter requests that came before are not repriced and stay at what they were originally charged. This behavior belongs to Claude Haiku 5.5, which is priced by prompt length and evaluates each request on its own.